**Connect tokens section as a clue to tunnel type**

The **Connect tokens** section on an MCP tunnel's page in claude.ai helps tell tunnel types apart: a page without it belongs to a research preview tunnel. Two other signs point to the same conclusion, a **Beta** badge and **Beta token**. If your tunnel shows any of the three, read the guidance on upgrading from research preview before you add an MCP server under Claude Enterprise.